When a legal entity contributes to the Anthropic SDK for Rust, it is counted as one Contributor together with every entity that controls it, that it controls, or that is under common control with it. The party entering the agreement with Anthropic, PBC is either the copyright owner or a legal entity the owner has authorized. The project's Individual Contributor License Agreement v2.2 sets out both rules in section 1, in its definition of "You."